A contributor has changed a code cell in a tutorial notebook and is about to commit. The results saved below the cell came from the older code, and he is tempted to rerun everything or retype the numbers so they line up.

In the knowledge-wiki quickstart, the Claude Managed Agents example in `managed-agents/knowledge-wiki` of Anthropic's `claude-quickstarts` repository, he should do neither. The directory's `CLAUDE.md` says that anyone editing the folder to commit a change should leave the saved outputs of `distill_documents_into_knowledge_wiki.ipynb` alone. The reason is that they record a real run. He commits his edit without regenerating the outputs and without hand-editing them to match the newer code.

The rule applies only to committed changes. A user who is running the notebook for themselves, such as an analyst trying the M&A example, runs it as normal.